The `ops` channel is the default audience in the routing table of notify-templates, a skill of the StockPilot inventory-agent workshop. It receives low-stock alerts, reorder recommendations, cycle-count adjustments and weekly reports, which the table sums up as "Almost everything." A second row adds `@here` to the `ops` message in two situations: an active or imminent stockout on a top-100 SKU, or a supplier delay that causes a stockout within 7 days.